**Can I run my own version of dreaming with my own prompts?**

*We've tried dreams in Claude Managed Agents, the research-preview jobs that reorganize a memory store from past sessions. They work, but I want a say over more of the process.*

You can build your own dream. The Claude Cookbook recipe "Dreaming with a dynamic workflow" shows how, using prompts and models that you select. With a custom dream, three decisions are yours: when it runs, which transcripts it reads, and what it does with them. The recipe is at https://platform.claude.com/cookbook/managed-agents-cma-dreaming-with-a-dynamic-workflow.